**How much approval time should I budget for launching Sign in with Claude and for a logo change next month? Anthropic bills our company by invoice, if that matters.**

It matters a lot, because you can budget no review time for either. When Anthropic invoices your organization, an arrangement called invoiced billing, a Sign in with Claude OAuth app is live the moment you publish it in the Claude Console. Later changes, such as the new logo, need no review.

The standard path is different: a published app normally shows **In review** unless Anthropic approves it at once, and a new name, logo, or homepage sends a live app back to review. Signing in with Claude is in beta, so this behavior can change.